**I want my setup script to stop early if the Compliance API isn't enabled. We're a linked Claude Console org that signed the EFS terms. Is there something programmatic, or only a UI check?**

Both exist. For a linked Claude Console organization with Enterprise Frontier Safeguards (EFS), the script can call the Admin API's Get Compliance Settings endpoint using a Console Admin API key created after the terms were accepted. When the Compliance API is on, `state.type` in the response is `enabled`, so have the script continue only on that value.

For a manual look, open the Compliance page in the Claude Console at `platform.claude.com/data-controls/compliance`. The **Compliance API** toggle appears locked on, which is expected: the organization can't turn it off itself.